`maxSurge: 0` and `maxUnavailable: 1` are the `rollingUpdate` values for a Helm install of the Claude Enterprise MCP tunnel stack that must run at the tunnel client limit. They give a rollout that stops an old pod before a new one starts. Add `strategy` under the `gateway` key already in `values.yaml`, then apply the change.

```yaml
gateway:
  strategy:
    type: RollingUpdate
    rollingUpdate: {maxSurge: 0, maxUnavailable: 1}
```

With one replica, this strategy leaves the cluster without a connection during a rollout, and the outage continues if the new pod can't connect.